**Lining things up without counting spaces**

Yuki is a game developer whose Claude Code mod shows a few status words side by side. She pads strings with spaces to separate them, and she has to recount whenever a word changes.

Layout in a mod is the job of the `Box` element. It places its `children` across with `flexDirection: 'row'` or down with `flexDirection: 'column'`, and props such as `gap` and `columnGap` set the spacing. One `Box` can sit inside another:

```javascript
Box({
  flexDirection: 'column',
  gap: 1,
  children: [
    Box({
      flexDirection: 'row',
      columnGap: 4,
      children: [Text({ children: ['build'] }), Text({ children: ['test'] })],
    }),
    Text({ children: ['ready'] }),
  ],
})
```

In this JavaScript, `columnGap: 4` puts the two words four columns apart, and `gap: 1` leaves a blank row before the last line.